**Defining a reusable debugging agent in Python**

To store a model, a system prompt and the built-in tools as one config that many Claude Managed Agents sessions can share, a Python program supplies a name, a model ID, the system text and a tools list to `client.beta.agents.create`. A `metadata` dict can be added but is not required, so this example leaves it out. The model ID shown, `claude-sonnet-5-5`, is the default in the April 8, 2026 Claude Cookbook tutorial on fixing failing tests.

```python
from anthropic import Anthropic

client = Anthropic()

agent = client.beta.agents.create(
    name="test-fixer",
    model="claude-sonnet-5-5",
    system="Run the tests, read the failures, fix the code, repeat until green.",
    tools=[
        {
            "type": "agent_toolset_20260401",
            "default_config": {
                "enabled": True,
                "permission_policy": {"type": "always_allow"},
            },
        }
    ],
)
```